**Q: Matillion has its own pipeline language, so presumably they had to train Claude on it first?**

No training was required, according to Anthropic's Matillion case study. Matillion's Data Pipeline Language (DPL) is a proprietary, YAML-based language that was designed to be human-readable. Matillion started from a similar assumption to yours, expecting that large language models (LLMs) could not understand a language with no public training data. The company instead found that Claude understood DPL immediately, respected instructions and consistently generated valid pipeline definitions. The case study presents this discovery, that a human-readable format was also machine-readable, as the starting point for Maia, Matillion's AI assistant. It does not specify which Claude version was involved.